Listener mail for a podcast network arrives by the hundreds, and the producer wants an agent on Claude Managed Agents (beta) to sort it, look up the guests that people suggest, and file pitches. The developer assumes the only instructions come from the system prompt that she wrote.

Every email is untrusted input: text that someone outside her team can write. Such text can tell the agent to use a powerful tool it holds, such as `bash` or a tool that uses a credential. She should check the agent's tools and credentials against everything it reads.

The untrusted category covers more than email. It includes support tickets, uploads, webpages, search results, repository files, MCP server results, custom tool results that carry outside text, and end-user messages that her own application relays into the session.